**Mobile app restriction is a policy control**

The Mobile app restriction setting, available on Team and Enterprise plans, is a policy control for official Claude apps. It isn't designed to stop a modified app or a custom client, and a restriction may briefly not apply during a service disruption. For stronger controls, use it together with SSO, device management, and IP allowlisting, which is in public beta on Enterprise plans.